**Turning one growing session into a coordinated stream of work**

An indie developer on a Max plan started a session to upgrade one dependency in his game's backend. It uncovered a dozen related chores, which he now tracks in a text file.

He can turn that session into a Claude Code project. In Projects, which is in public beta, a project is one conversation where Claude coordinates work and starts parallel threads. Because he started the session himself, he opens its sidebar menu or **Move** submenu and picks **Continue in project > Continue as new project**. The new project opens, and Claude reads the session and posts **Setup recommendations** in the project conversation for him to confirm.

His original session stays in the session list. If it was in the middle of a turn, it keeps running, so he stops it himself unless he wants both working at once. Team and Enterprise plans don't show **Continue in project**.